An instructional technology coach is preparing a training day for sixty teachers. In a practice run, she spent the first ten minutes telling people which Claude model to pick, and she considered printing a card for every desk with the model's name on it.

An admin can make this choice centrally. Her district has a Claude for Teachers organization, the free Claude Enterprise organization that US K-12 schools and districts can set up, and its admins can set a default model for the organization in Organization settings. The coach needs to ask whoever administers the organization to set the model she plans to teach with as the default. The default model is distinct from model access. If the district also wants to limit which models a given teacher can use, the admin does that by assigning roles, which are managed in Organization settings too.